**We sell an add-on for one particular piece of software, so I really just want companies that already run it, plus someone senior to talk to. Can Claude do that through Apollo?**

That case is named directly in the Apollo.io listing in the Claude marketplace: the connector can find companies using a specific technology and the senior people who work there. Technology stack, meaning the set of technologies a company uses, is one of six criteria for company searches in Apollo's database. The other five are industry, size, funding, hiring, and headcount growth. A seller of an add-on could ask Claude to search Apollo for companies that use the software in question and then for the senior people at those companies.